**Does the claude-for-legal Commercial Counsel plugin only do things when I type a command, or does anything run in the background?**

It does both, and the plugin keeps the two apart. Interactive commands, such as `/commercial-legal:review [file]`, run when you invoke them and are meant for the times you are working a matter.

Three scheduled agents cover what moves while you are not looking. renewal-watcher watches the renewal register, deal-debrief watches recently signed agreements for playbook deviations, and playbook-monitor watches the deviation log. The first two run weekly on Monday by default, while playbook-monitor is data-triggered after each deal-debrief.